**Is the prompt cache paid for again when my code switches models after a refusal?**

It can be, and the Claude API has a mechanism aimed at that double cost. The mechanism is relevant when Claude declines a Messages API request (`stop_reason: "refusal"`) and the application implements the retry on another Claude model itself. It can remove the second prompt-cache payment, but only in the places where it works, which the developer should check first. Its name is fallback credit.